A technician stands at a stopped conveyor and needs to know what failed. Upstairs, the maintenance manager is planning next year's spending and needs to know which machines have cost the plant the most over time. Both are asking about breakdowns, but they are asking different questions.

The breakdown-diagnosis skill in the Claude for Manufacturing plugin serves both. Its normal mode asks what is wrong with this machine right now. It goes deep on one asset and is read by "a technician holding a wrench". Its batch mode, called the bad actor ranking, asks which machines are hurting the plant most over time. It ranks every asset and is read by "a maintenance manager holding a budget". The ranking answers a different question from the rest of the skill, and it is built as a mode of breakdown-diagnosis rather than as a separate report.